**Making Claude Tag DMs work for everyone on Slack Enterprise Grid**

A person on Slack Enterprise Grid can use one-to-one direct messages with Claude Tag only if their home workspace has been paired. Pairing a single workspace therefore leaves people based in other workspaces without DMs, while pairing the entire grid covers all of them. Both options come back in the reply when a Slack Org Owner or Org Admin posts `@Claude connect`. The code beginning `workspace_` is for one workspace; the grid-wide code begins `enterprise_`.